# Questions and answers on the data-visualization skill's chart advice

**When is the skill supposed to be used?**
The `data-visualization` skill, found in the `data` plugin of Anthropic's knowledge-work-plugins repository, lists its uses as building charts, choosing the right chart type for a dataset, creating publication-quality figures, and applying design principles like accessibility and color theory. Its frontmatter (the metadata heading the file) carries the setting `user-invocable: false`.

**Does it ban any chart type outright?**
Yes, 3D charts. The skill says never to use them, reasoning that they distort perception while adding no information.

**Are two y-axes on one chart allowed?**
Dual-axis charts are permitted with caution. The risk is that they mislead by implying correlation, so the skill asks for clear labels on both axes.

**If stacked bars are recommended, why does the skill also warn about them?**
The two statements cover different cases. A stacked bar chart is the best chart for part-to-whole composition, ahead of a treemap for hierarchical data and a waffle chart. With many categories, though, the middle segments are hard to compare, and small multiples (a grid of small charts) or grouped bars take its place.

**What shows composition changing over time?**
A stacked area chart comes first, and a 100% stacked bar suits a focus on proportion.

**Which charts cover maps, processes and networks?**
Geographic patterns go on a choropleth map, which shades regions by value, with bubble maps and hex maps as alternatives. Flows and processes go in a Sankey diagram, or a funnel chart for sequential stages. Relationship networks get a network graph, with a chord diagram as the second option.